A financial-modelling assistant on Claude Fable 5.1 leaves old reasoning out of requests while a session is large. When room frees up, the developer's code restores it, hoping for better continuity. The newer reasoning then fails validation.

Fable 5.1 has preserved thinking: each `thinking` block's signature records the messages that came before it, and the Claude API requires a match when the transcript returns. Blocks generated while the old one was missing were produced against a history without it. Putting the removed block back invalidates the thinking produced while it was gone.

Removal therefore runs in one direction. Once her code drops a thinking block, it records the strip and leaves that block out of all later requests in the conversation.